Once an incoming cease-and-desist letter has been triaged, something has to decide where the matter goes next. In Anthropic's claude-for-legal repository, that routing depends on both the triage memo's recommendation and the user's confirmation. Depending on them, the matter may move to a response letter, a negotiation track, outside counsel, or a closed triage record. This routing is Step 7 ("Hand off"), the last step in receive mode of the ip-legal plugin's `/ip-legal:cease-desist` skill, the mode started with the `--receive` flag.